`tool.check` is a Claude Code engine event that is raised only when some loaded plugin hooks it. Because the `sec-default` security mod hooks it, every tool call runs the `tool.check` chain wherever that mod is seated; previously only a session with such a plugin did. Behind a rollout flag there is a shortcut: a `tool.check` on which only the built-in copy's hook could run skips the chain, provided the check succeeds and no `user`-tier module (the tier of plugins a person installs) is loaded.